**Pin or replace: two ways past an exporter import error**

A knitting-pattern converter built on the Anthropic TypeScript SDK is ready to ship spans to a dashboard. Importing `@opentelemetry/exporter-trace-otlp-http` stops it with "Named export 'SeverityNumber' not found".

The cause is a version conflict. From version 0.300.0, the exporter needs a newer `@opentelemetry/api` than `@opentelemetry/sdk-trace-node` allows.

To keep `@opentelemetry/sdk-trace-node`, install an earlier exporter:

```bash
npm install @opentelemetry/exporter-trace-otlp-http@"<0.300"
```

To use the latest exporter, remove `@opentelemetry/sdk-trace-node` and install these packages in its place:

```bash
npm install @opentelemetry/api @opentelemetry/sdk-trace @opentelemetry/context-async-hooks @opentelemetry/core
```

The second route also means setting up the tracer provider, the OpenTelemetry object that creates spans and passes them to the exporter, following the Anthropic SDK tracing setup. Register it before the first Claude call that you want to trace.